Feeding schedules for an aquarium's tanks are produced by an agent, and the keepers' tablet app reads them from a folder on the aquarium's server. The developer has the run finishing cleanly but no code yet to bring the results onto that server.

With Managed Agents on Claude Platform, a short TypeScript loop does it. It walks `files.data`, skips entries that are not downloadable (the list also holds mounted inputs), downloads each by ID, converts the response to a `Buffer` and writes it.

```typescript
import fs from "fs";

const outDir = `session_files/${session.id}`;
fs.mkdirSync(outDir, { recursive: true });

const files = await client.beta.files.list({
  scope_id: session.id,
  betas: ["managed-agents-2026-04-01"],
});
for (const f of files.data) {
  if (!f.downloadable) continue;
  const resp = await client.beta.files.download(f.id);
  const buffer = Buffer.from(await resp.arrayBuffer());
  fs.writeFileSync(`${outDir}/${f.id}`, buffer);
}
```

The path ends in `f.id` on purpose: `f.filename` is untrusted and must not be used as a path.